The repository at https://github.com/modelcontextprotocol/access is where a Model Context Protocol (MCP) group's members list and access list are kept. Keeping those lists current, looking after the group's documentation, and actively bringing in and holding on to members from a representative range of organizations and viewpoints are the job of the group's Leads. SEP-2149, the Final proposal on group governance and charters created 2025-01-15, assigns these tasks to all Leads, whether they run a Working Group or serve as Facilitator of an Interest Group.